Two regional admins at a garden-center chain open the same edit screen in an internal tool, each adjusts Claude's Slack instructions, and each clicks save. The tool's developer hoped to send a version number so that the second save would be refused.

The Claude Tag API (beta, Claude Enterprise organizations only) has no such check, because no request takes a precondition. When two callers change the same setting or the same Bundle's instructions, timing decides the result:

- **One after the other:** the last write wins, replacing any change made since that caller's read.
- **During your request:** your request can return a `409` conflict error.

The `409` therefore doesn't protect against a stale screen. The tool can re-read the current value just before saving to narrow the gap, or let one admin edit at a time, and it should report a `409` as an overlapping change.